**Decision guide: ordinary compaction loop or background compaction?**

Both approaches on Claude Platform send the same compaction request and get back the same compaction block, a summary that stands in for earlier messages. Continuing from the summary and dealing with a missing summary or an error also work identically. The choice comes down to two differences: whether the conversation keeps running during the request, and when the swap takes place.

*Can the conversation pause?* The ordinary loop waits for the compaction response. Background (async) compaction lets turns continue on the full history and swaps the block in later. Choose it when you want the summary request out of the conversation's way.

*Is there rate limit headroom?* While the summary is being written, two requests are open at the same time, and the compaction request draws on your rate limits like any other.

*Is there context headroom?* The full history keeps growing until the swap. Start the background request while the context window can still hold the turns that will arrive in that interval.

*Is your model supported?* Background compaction is in beta (header `compact-2026-09-04`) for these models:

- Fable: `claude-fable-5-2`, `claude-fable-5-1`, `claude-fable-5`
- Mythos: `claude-mythos-5-2`, `claude-mythos-5-1`, `claude-mythos-5`, `claude-mythos-preview`
- Opus: `claude-opus-5-6`, `claude-opus-5-5`, `claude-opus-5`, `claude-opus-4-8`, `claude-opus-4-7`, `claude-opus-4-6`
- Sonnet: `claude-sonnet-5-6`, `claude-sonnet-5-5`, `claude-sonnet-5`, `claude-sonnet-4-6`
- Haiku: `claude-haiku-5-5`

All eighteen are available for this feature on the Claude API. Other platforms may offer a subset: Amazon Bedrock's Messages API, for instance, does not list Claude Opus 5.6 for it.